An admin trying to give a Slack channel a Claude Tag credential, or to remove it from a channel, may find that the connector's page won't make the change. Check whether the credential lives in a bundle, a group of access applied to places together, that also contains other things such as additional connectors. A credential held that way can be neither added to a place nor taken off one through **Assign access**, the part of the page that lists where Claude can use the connector.